**`otlpTracesEnabled` in Claude Desktop**

`otlpTracesEnabled` is the boolean MDM key, deployed by plist or registry, that Claude Desktop describes as "Export traces". It was added in v1.22209.0 on 2026-07-16 and was labeled beta in that release. The equivalent for a local configuration file or a bootstrap remote configuration is the `tracesEnabled` field, nested inside the `otlp` object:

```json
{
  "otlp": {
    "tracesEnabled": true
  }
}
```